Once `org:billing_attribution` is removed from an OAuth app, it stays removed. The scope is the deprecated one in Linked billing, which is in beta on Claude Platform, and an app can have it if the app predates `billing:attribution`. Removal happens on the app's **Permissions** tab in the Claude Console and needs the Admin role in your Claude organization. The step is final: you can't add the scope back to the app afterward.